For any production system that can be reached from the internet, hardware-backed identity is the target state that Anthropic increasingly recommends for AI agents. It strengthens cryptographic identity, which is what enables non-repudiation. Making an agent's identity hard to forge takes identifiers that are cryptographically rooted, since a merely unique identifier only labels the agent. That requirement now applies from the minimum level, the Foundation tier, in Anthropic's "Zero Trust for AI Agents."